A user who tells Claude "dedupe", "this data is messy" or "standardize this column" is using wording that triggers a specific skill. The same is true of "fix formatting", "normalize this data", "clean up this sheet" and "clean this data". These requests signal a spreadsheet that is inconsistent, messy or not yet ready for analysis, which is the situation clean-data-xls is written for. The skill is part of the financial-analysis plugin in the anthropics/financial-services GitHub repository.